**What does social-link-cta-review look at?**

This skill, part of the Social Posts Skills - Automations.app plugin in the Claude marketplace, examines four things about an organic post: the copy, the link intent, the destination and the tracking plan. CTA stands for call to action. According to the plugin's listing, the skill assesses whether those four elements support a clear, honest next action. For a post that invites readers to follow a link, the review would weigh the wording, the purpose of the link, where it leads and how it is to be tracked against that standard.